After a hotel group moves its guest-review summarizer onto a locked-down server, every call to the Claude API times out. The new server may only open connections to destinations that the network team has approved, and Anthropic isn't among them yet.

Anthropic publishes fixed inbound IP addresses, which are the addresses your network connects to when it reaches Anthropic. Add outgoing rules for both IPv4 ranges:

```text
160.79.104.0/23
153.61.224.0/22
```

These ranges serve the Claude API, Claude Console and claude.ai, including Team and Enterprise plans. They're the right choice here because the summarizer calls Anthropic directly. If the hotel group later switched to Claude Platform on AWS or Claude Models on Google Cloud (Anthropic managed), its API requests would go to the cloud provider's endpoint, and these two ranges would no longer apply to them.